**Questions and Answers on the Slack–Anthropic Collaboration**

These answers draw on Anthropic's customer case study of Slack, a Salesforce company whose AI features use Claude models.

**What did Slack want from a model?**
Anthropic reports that Slack selected Claude for human-like understanding and nuanced conversation analysis. The scale is billions of messages and files a day, and the study's claim is that Claude models, with no version specified, are equipped to process that unstructured data and make it accessible and actionable.

**What part did security play in the partnership?**
The study says the partnership was solidified by Anthropic's commitment to safety and compliance. Slack's AI solution has to meet security and data protection needs for all of its customers, and the study stresses large enterprises in particular.

**Is a concrete security outcome reported?**
One is. Among the results of the collaboration, the study states that Slack's Claude-powered AI respected content and channel permissions for enterprise security.

**Did the collaboration affect how Slack builds products?**
Samuel Messing, Slack's VP of Engineering for search and AI, said it did. By his account, working closely with Anthropic helped the Engineering and Product teams accelerate prototyping and model testing, and Claude's capabilities let Slack make meaningful improvements across its platform.

**Does Slack use Claude for its own engineering work?**
Robert Ansel, a Staff Site Reliability Engineer at Slack, said the team fixes bugs with Claude Code and uses it to help teams move faster. Claude Code is Anthropic's agentic coding tool, able to understand a codebase, edit files and run commands.